Before recommending a legal software vendor, a procurement analyst wants two answers: who started the company, and who already relies on it. For Wordsmith, which builds AI-powered legal technology for in-house legal teams, Anthropic's customer case study supplies both. The company was founded by its CEO, Ross McNairn, a former lawyer turned CTO, so his background covers legal practice as well as the role of chief technology officer. On customers, the case study says Wordsmith serves thousands of legal teams, ranging from Fortune 500 companies to leading technology firms. The analyst can record the founder's name and career path in the vendor file, and should attribute the customer figure to the case study.